**Two scopes, two kinds of Linked billing customer**

With Linked billing, a beta feature of Claude Platform OAuth on the Claude API, a product's customers pay for their Claude usage through their own Claude organizations. The scope that a customer approved determines how the product's OAuth app can bill them. The current scope is `billing:attribution`. Apps that were registered before it existed may also carry its deprecated predecessor, `org:billing_attribution`.

| | `org:billing_attribution` only | `billing:attribution offline_access` |
| --- | --- | --- |
| Status | Deprecated | Current |
| Customer gets tokens of their own | No | Yes |
| Scopes in the request | Must be the only one | Sent together, without the deprecated scope |

The first column holds a trap. Exchanging the authorization code still yields a field named `access_token`, yet that value doesn't belong to the customer and must not be treated as if it did. The only way to bill someone in this column is as the operator service account, the identity under which the app's back end authenticates.

The two columns can't be merged into one request. A pushed authorization request, in which the app tells `auth.claude.com` which scopes it wants, fails with `invalid_scope` when `org:billing_attribution` appears beside `billing:attribution` or beside `offline_access`. Since `offline_access` is the scope that brings a refresh token, adding it to the old scope is not an upgrade path. The approval that issues a customer's own tokens names `billing:attribution offline_access` and drops the old scope from the request.

Dropping the scope from a request differs from removing it from the app. Removal happens on the app's **Permissions** tab in the Claude Console, and it is permanent: once `org:billing_attribution` is gone from there, the app can't have it again.